**When a .gitignore offers no protection**

Under any version control system other than git, a `.gitignore` file shields nothing, so a credential inventory saved in the project folder could still be committed. Claude therefore checks for `.svn`, `.hg` and `CVS` too. Lacking a git repo, it declines `--show-secrets` and places the inventory file `SECRETS.local.md` in `~/.modernize/$system/`, where `$system` is the assessed system, then explains the location and the reason to the user. This fallback is specified by the modernize-assess command of the code-modernization plugin.